Each storefront on a marketplace gets a shopping assistant configured by a small file: which Claude model, whether thinking is off, whether it may search the web or run code. Bad combinations surface only after deployment, and the team wants its build pipeline to catch them.

The Models API can back that check, using two capability fields added in October 2026 to `GET /v1/models` and `GET /v1/models/{model_id}`:

- `capabilities.thinking.types.disabled`, added October 5, reported whether a model accepts `thinking: {type: "disabled"}`, which turns thinking off.
- `capabilities.server_tools`, added October 6, reported whether a model accepts the web search and code execution tools.

The pipeline step fetches the configured model, compares the file's settings with these fields, and fails the build on a mismatch. For code execution specifically, it reads `capabilities.server_tools.code_execution`.